**Workspace input-token limits and the organization limit (Claude API)**

A workspace limit of type `input_tokens_per_minute` or `input_tokens_per_minute_cache_aware` in the Claude API applies alongside the organization's limit, not in place of it. The rule is the same for both types, although the first counts every input token including cache reads and the second does not count cache reads. Setting either one on a workspace leaves the organization's limit in effect.